**Q: Aren't the Files and Skills APIs still beta-only in the Anthropic Ruby SDK? A tutorial I followed last spring treated them that way.**

That tutorial is out of date. Version 1.64.0 of the Anthropic Ruby SDK, released on 2026-08-19, made the Files API and the Skills API generally available. The same release added the computer use and browser use toolsets.

The beta resources changed soon afterward. In version 1.67.0 (2026-08-27), `client.beta.files` and `client.beta.skills` stopped sending the `files-api-2025-04-14` and `skills-2025-10-02` headers and began returning the same shapes as `client.files` and `client.skills`. Code written against the older beta shapes should be checked when you upgrade past 1.67.0.